Kenji, a student building his first Claude Code plugin, has just edited his settings to connect a database server. His command cannot find any of the server's tools, and he does not know where to look.

Under "Tools Not Available", the plugin-dev toolkit's mcp-integration guide in `anthropics/claude-plugins-official` lists four things for missing MCP (Model Context Protocol) tools:

- Check that the MCP server is configured correctly.
- Check that the server is connected, using `/mcp`.
- Check that tool names match exactly, because they are case-sensitive.
- Restart Claude Code after configuration changes.

Since Kenji just changed his configuration, the restart applies to him directly. He can then run the command below, which shows the available servers and the full tool names to compare letter by letter against his command file:

```bash
/mcp
```